**Keycloak ignores `typ`. How do I make it accept only real Managed Agents grants?**

*I've read that Keycloak won't look at `typ` on the JWT. What tells it that the thing it received from our self-hosted Claude Managed Agents deployment is really a grant?*

Require the `platform` claim instead. Only workload authorization grants carry `platform`, so enforcing it replaces the `typ` check that Keycloak lacks. The setup has two pieces:

1. Add a client profile with a `jwt-claim-enforcer` executor that limits `platform` to `managed_agents`.
2. Apply that profile with a client policy whose `identity-provider-alias` condition lists the identity provider that you added for the deployment.

If the deployment's `platform` value ever changes, grants fail until you update the profile, so ask the deployment's operator to tell you before an upgrade.